**`add_vector` in step 3 of the RAG flow**

`add_vector`, a method of the custom Python `VectorIndex` class, stores an embedding (a numerical vector) together with a metadata dictionary. Step 3 of the RAG (Retrieval-Augmented Generation) flow in the Claude Academy course "Claude with Amazon Bedrock" creates the vector store, pairs each embedding with its text chunk using `zip`, and saves the chunk under the key `"content"`.

```python
store = VectorIndex()

for embedding, chunk in zip(embeddings, chunks):
    store.add_vector(embedding, {"content": chunk})
```